A CI job calls the Claude API with `ant`, the Anthropic CLI, and authenticates through Workload Identity Federation under a rule that requires a workspace ID. The job exports `ANTHROPIC_WORKSPACE_ID`, yet the value never reaches the exchange, since `ant` leaves it out when running without a profile. The workspace ID belongs in a federation profile instead, under the `workspace_id` key. The job then selects that profile by putting its name in `ANTHROPIC_PROFILE`.